**Adding one small key to Claude Code managed settings seems harmless. Could it affect anything else in Claude Desktop?**

It could. New Claude Code managed settings can replace Claude Desktop's policy, and that includes the sandbox. The risk comes up whenever an administrator needs a key in those settings for Claude Desktop users. One case is `disableDesktopLocalSessions`, which turns off Code sessions on the device and goes there when users applied the configuration locally. Another is `disableRemotePreviewScripts`, which stops HTML previews in SSH remote sessions from running the file's scripts. Anthropic has a procedure for this, called "Add a key to Claude Code managed settings"; follow it when you put a key in those settings.